Samuel, a bioinformatics researcher, has a long job running on a lab server that never sends notifications. His workaround is to ask Claude Code "is it finished yet?" every so often. A colleague suggests having events pushed into the session, but this server has nothing to push.

Session-scoped scheduled tasks fit his case. They poll on a timer, so the check repeats at intervals without any outside system starting it.

Channels work the other way. A channel is an MCP server that pushes messages, alerts, or webhooks into a running Claude Code session, and Claude reacts as they arrive. They would suit Samuel if the server sent a webhook on completion. Channels are a research preview, opted in per session with `--channels`, unavailable on Amazon Bedrock, Google Cloud's Agent Platform, or Microsoft Foundry, and blocked for Team and Enterprise organizations until enabled.